`.Raw()` is the final call when reading the error type of an errored Claude message batch result in the Anthropic C# SDK. The path to it starts at `failed`, the variable produced by `TryPickErrored(out var failed)`, goes through `.Error` twice, and reaches `.Type`. Logging the value beside the request's `CustomID` shows which request had which error type.

```csharp
if (item.Result.TryPickErrored(out var failed))
{
    Console.WriteLine($"{item.CustomID}: {failed.Error.Error.Type.Raw()}");
}
```